Reducing effort on Claude Fable 5 is the right adjustment in two situations. The first is a task that does complete but takes longer than it needs to. The second is a preference for a quicker, more interactive working style. Effort is the setting that trades intelligence against latency and cost, and `high` is the suggested default for most tasks, with `medium` and `low` below it.